"Introduction and AI Fluency framework" is one part of the Claude Academy course "AI Fluency for pK–12 Educators". It holds three lessons, in this order: "Welcome to AI Fluency for educators", "The 4D Framework" and "Explore!". The last of them, "Explore!", is Lesson 4 of the course's 10 and is listed at 1 minute. The lesson that follows it, "AI capabilities and limitations", belongs to the next part, "How AI works".